**How to consume task responses in an MCP client**

The MCP Tasks extension lets a Model Context Protocol server return a task, a durable handle for long-running work, in place of an immediate result. A client needs five things to consume these responses.

**1. Declare support.** Put the extension in the per-request capabilities, which travel in each request's `params._meta`:

```jsonc
{
  "jsonrpc": "2.0",
  "id": 1,
  "method": "...",
  "params": {
    // Other fields...
    "_meta": {
      // Other fields...
      "io.modelcontextprotocol/clientCapabilities": {
        "extensions": {
          "io.modelcontextprotocol/tasks": {},
        },
      },
    },
  },
}
```

**2. Expect two result shapes.** Results are polymorphic. A supported request such as `tools/call` can come back as the standard result or as a `CreateTaskResult`, which is marked by `resultType: "task"`. Your code must be ready for either one.

**3. Poll until the task ends.** Send `tasks/get` with the `taskId` that the server returned, and respect the `pollIntervalMs` value between calls. Keep going until the status is terminal, meaning `completed`, `failed`, or `cancelled`.

**4. Answer input requests.** A status of `input_required` means the server is waiting on the client. Read the `inputRequests` map, present those requests to the user or the model, and send the responses back with `tasks/update`.

**5. Save task IDs durably.** The client must persist each `taskId` so that it can resume polling after a crash or a restart. An ID that exists only in process memory does not survive either event.